**Our gateway alias for Sonnet 5 isn't getting the 1M window**

*The alias `acme-claude-sonnet` routes to Claude Sonnet 5, but sessions in Claude Desktop on third-party (3P) compact early. How do I tell it what's behind the name?*

Set `behavesAs` on the alias's entry to the real model's ID. Claude Sonnet 5 has a native 1M context window, and new sessions on a gateway alias assume the window of the model that `behavesAs` names.

```json
{
  "inferenceModels": [
    {
      "name": "acme-claude-sonnet",
      "behavesAs": "claude-sonnet-5"
    }
  ]
}
```

Users need to relaunch Claude Desktop and open a new session on the alias. That session can then run past 200K tokens without compacting.